A developer at a recruiting startup has compiled her Zoom meeting program on Linux, but the last build step cannot find some libraries. She wants a list to compare against her own build file.

The CMakeLists.txt template in the Meeting SDK Linux reference, part of the partner-built Zoom plugin (anthropics/knowledge-work-plugins), includes three Zoom Meeting SDK link directories, the folders searched for libraries. It then links its `meetingSDKDemo` executable:

```cmake
link_directories(${CMAKE_SOURCE_DIR}/lib/zoom_meeting_sdk)
link_directories(${CMAKE_SOURCE_DIR}/lib/zoom_meeting_sdk/qt_libs)
link_directories(${CMAKE_SOURCE_DIR}/lib/zoom_meeting_sdk/qt_libs/Qt/lib)

target_link_libraries(meetingSDKDemo ${GLIB_LIBRARIES} ${GIO_LIBRARIES})
target_link_libraries(meetingSDKDemo gcc_s gcc)
target_link_libraries(meetingSDKDemo meetingsdk)
target_link_libraries(meetingSDKDemo glib-2.0)
target_link_libraries(meetingSDKDemo curl)
target_link_libraries(meetingSDKDemo pthread)
```

The executable links against the GLib and GIO libraries, gcc_s, gcc, meetingsdk, glib-2.0, curl and pthread. She should check that both `qt_libs` folders appear in her file alongside the main SDK folder.